**Two courses in Claude for K-12 have almost the same name. Which one do I take?**

Choose by whose fluency you are trying to build. If it's your own, take "AI Fluency for pK–12 educators," which helps pK-12 educators develop practical AI fluency in support of student learning. If you want to lead AI fluency training for fellow educators, take "AI Fluency for pK-12 Train the Trainer," which supplies a ready-to-run workshop kit for that purpose.

Both courses sit under "Start here" in Claude Academy's Claude for K-12 collection, and both rest on the 4D Framework. They differ in length: about 3 hours for the educators course and about 45 minutes for Train the Trainer.